**Who sends the first prompt when I use the Python session tool runner for Claude Managed Agents? I assumed it drives the whole conversation.**

You send it. The session tool runner, created with `client.beta.sessions.events.tool_runner`, has three jobs: it executes the custom tool calls that are allowed, it sends their results to the session, and it reconnects.

The conversation stays with an event loop that you write and run beside it. That loop sends the `user.message`, displays the agent's messages, and sends `user.tool_confirmation` events for calls that are paused for a decision. The runner handles none of those three. Write your loop with the async client, and have it reconnect until the turn is over. Use the latest SDK as well, because an older runner can run a denied call.